**Proposal and verdict: making the plugin inventory incremental**

*Proposal.* Our nightly security job reads every plugin in our Claude Enterprise organization through the Plugins API and downloads flagged archives. To cut traffic, process only the plugins whose `updated_at` moved since the last run, and stop downloading files we have seen.

*Verdict on filtering by `updated_at`: rejected.* The timestamp normally reveals new content or a new served version, but it has three gaps.

1. A change to `content_scan` alone leaves it untouched. A scan verdict that arrives late would never be read.
2. A waiting version, which is stored but not yet served, moves it on becoming the served version and not necessarily on being stored. The job has to compare `latest_version_id` with the value saved from the previous run.
3. A plugin removed by a Git synchronization or an account deletion vanishes with no event. Its absence from the complete list is the only sign.

The job therefore keeps requesting `GET /v1/organizations/plugins?limit=100`, following pages until `next_page` is `null`, and reading `reach` and `content_scan` for each plugin every night.

*Verdict on skipping downloads: accepted with a condition.* Archives come from this endpoint:

```
GET /v1/organizations/plugins/{plugin_id}/versions/{served_version_id}/content
```

The files of a version never change, so fetching a reviewed version again yields nothing new. The condition concerns the scan: if the version's `content_scan` has changed since the review, it must not be skipped. The job will record each reviewed version's ID together with the scan result seen at the time.